**Why a wallet payment option is missing from Claude, Cowork, and Claude Code**

Someone looking in Claude, Cowork, or Claude Code for a way to pay through Stripe's wallet won't find one at present. Using it depends on three conditions: the person is on a Pro or Max plan in the US, has a US payment method, and is working in Claude Duet, which is a research preview. When all three hold, the person can connect the wallet, named Link, and approve purchases with it.